**Q: EFS to ZDR migration: mark on or off? And where do the requests go?**

Leave the mark on. On Claude Platform, a single eligibility mark on the customer's user profile covers both Enterprise Frontier Safeguards (EFS) and zero data retention (ZDR). For a customer you'll serve with ZDR, the only change is moving their traffic off EFS.

Send their requests through the workspace for ZDR traffic, unless the rules for stopping ZDR apply, and keep including the user profile ID. The usual preparation for a move still comes first: check how to serve customers without EFS, and ask the customer beforehand if they hold their own bucket. Removing the mark is the path for customers who won't have ZDR.